**How a restricted sandbox proves that the internet is out of reach**

One IPv4 address, `1.1.1.1`, and one IPv6 address, `2606:4700:4700::1111`, represent the internet when a self-hosted Claude Managed Agents sandbox starts on Kubernetes with `egress.mode` set to `closed` or `gateway`. Each is tried on TCP ports 53, 80 and 443. DNS destinations get a narrower test, on TCP port 53 and nothing else. A `closed` sandbox also tries the cluster DNS servers listed in the pod's `/etc/resolv.conf`, while a `gateway` sandbox skips them. These probes are part of the startup checks, and a successful connection keeps the sandbox from starting.